**The question in the Cookbook's Apple example is about net sales. Did the generated sub-agent prompt stick to sales numbers alone?**

It went further. The Claude Cookbook recipe "Using Haiku as a sub-agent" (March 13, 2024) shows a prompt that Claude Opus 5.5 wrote for Claude Haiku 5.5 sub-agents, each reading one quarter's earnings PDF. That prompt included a part headed "Supplementary context (if available)". It requested gross margin for Products, Services and the total, with percentages; forward-looking commentary or guidance about upcoming net sales; and notable product or service launches during the quarter. It also asked for sequential, quarter-over-quarter comparisons, limited to those that the document itself states. All of these items were conditional on being available in the document.